**How do progress updates get to the model? Separate block type?**

*Our migration job logs a line per table, and I want Claude to hear about milestones.*

They use the same block type as any result. With async tools on the Claude Messages API, your first `tool_result` for the migration call has `status: "running"`, which makes the call async. Any result that you send afterward for that same call is a late result. When a late result again has `status: "running"`, it's a progress update, and the call stays open. Send one when a milestone passes, such as the orders table finishing. Once the migration is over, send a `tool_result` without `status: "running"`, because that is the final result that ends the call.